**Do I have to poll the threads endpoint to keep up with subagent state?**

*I'm used to systems where child jobs are invisible unless you ask for them.*

In Claude Managed Agents (beta), the session stream of a multiagent session announces thread lifecycle changes itself. Five events cover it:

- `session.thread_created`: a new thread exists.
- `session.thread_status_running`: it started activity.
- `session.thread_status_idle`: it awaits input or paused at the shared session budget.
- `session.thread_status_rescheduled`: it is rescheduling after a retryable error.
- `session.thread_status_terminated`: it terminated.

All five include `session_thread_id` and `agent_name`, so you can tell which thread changed and which agent runs in it. This view is condensed and omits some subagent tool calls; `GET /v1/sessions/{sid}/threads/{tid}/events` lists one thread's events when you need to drill in.